# Briefing: two design choices for a Zoom RTMS backend

Teams building on Zoom RTMS, the WebSocket protocol that delivers live meeting, webinar and Video SDK media to a backend, face two choices that the Zoom plugin's RTMS connection reference addresses directly. The plugin lives at `partner-built/zoom-plugin` in Anthropic's knowledge-work-plugins repository.

## Choice one: how media connections are arranged

After signaling succeeds, the backend opens media sockets in one of two modes.

In **Split** mode each media type gets a connection of its own. The reference rates this as the best option for most use cases and points out that the media server supports several connections, each with a different media type.

In **Unified** mode a single connection carries every media type. According to the reference, it suits real-time audio+video streaming or muxing, the situations in which keeping the streams synchronized matters.

A transcript-processing service and a live audio+video muxer would therefore land on different modes under this guidance: the first falls among the general cases for Split, and the second matches the stated case for Unified.

## Choice two: how the stream ends

A backend can be passive and wait until a stop webhook arrives or a socket fails. It can also take the lead by sending `STREAM_CLOSE_REQ`, a request for clean shutdown sent over the signaling socket. The reference advises the second approach whenever the app wants teardown to be deterministic. The expected sequence afterward is a `STREAM_CLOSE_RESP` reply and then the usual connection shutdown and cleanup.